**Q: Is there a session size that becomes risky when moving self-hosted Claude Managed Agents off 0.16.0? How do I estimate it?**

Watch for sessions with hundreds of megabytes of events. As a yardstick, 10,000 turns take about 140 MB, so 30,000 turns come to roughly 420 MB.

When you upgrade from 0.16.0 or earlier to 0.20.0, a session of that size can end permanently unless you do two things. Raise `limits.max_event_read_bytes` past the size of the session's events, and add server memory. Base the limit on your largest session.